**Running SQL synchronously and paging the results in BigQuery**

To run SQL synchronously through the BigQuery REST API, a client posts to `/projects/{p}/queries`, with `{p}` standing for the project. The bigquery-api skill in claude-tag-plugins outlines the body's field names this way:

```
{"query","useLegacySql":false,"timeoutMs","maxResults","dryRun","parameterMode","queryParameters","defaultDataset":{"projectId","datasetId"},"labels"}
```

That call is named `jobs.query`. Retrieving the results, or stepping through them page by page, takes a `GET` to `/projects/{p}/queries/{jobId}` with any of the parameters `pageToken`, `startIndex`, `maxResults`, `location` and `timeoutMs`. This second method is `jobs.getQueryResults`.